An IT technician reviewing a teammate's local setup asks two questions: where did these certificates come from, and what address is the sandbox manager listening on?

In Anthropic's openshell-policy quickstart, two `make` targets account for both when the NVIDIA OpenShell gateway runs in Docker:

```sh
make pki
make gateway-up
```

`make pki` creates the gateway's certificate authority (CA), its server and client certificates, and a JWT key. The certificates matter because this gateway requires mTLS, where client and server both present one.

`make gateway-up` starts the gateway on `127.0.0.1:18670` and registers it for the OpenShell CLI. With Docker Desktop on a Mac, that address is the loopback of the Linux VM, not of the Mac, and nothing on the Mac itself can reach that network. Both targets run on the machine itself rather than in the quickstart's ops container.